**Language Control in Zoom RTMS Transcript Handshakes**

The Zoom plugin in Anthropic's knowledge-work-plugins repository is a partner-built Claude plugin for planning, building, and debugging Zoom integrations. Its rtms skill includes a data types reference that lists the enums and constants of Zoom RTMS, in which a client and a server exchange numbered message types and the server delivers audio, video, screen share, transcript, and chat data.

The media handshake has two messages in that reference. The client sends `DATA_HAND_SHAKE_REQ` (message type 3), and the server answers with `DATA_HAND_SHAKE_RESP` (message type 4). Transcript data travels from server to client as `MEDIA_DATA_TRANSCRIPT` (message type 17).

For transcripts, the reference states that media handshakes now use two controls. The first, `src_language`, is the fixed requested transcription language. The second, `enable_lid`, is a boolean switch for Language Identification.

The value of `enable_lid` decides whether the transcription language may change while transcription is under way. With `enable_lid: true`, RTMS can automatically switch languages during transcription. Leaving the control out of the handshake has the same effect as setting it to `true`, so a client that sends only `src_language` has still allowed automatic switching.

The opposite behavior requires an explicit setting. When the handshake carries `enable_lid: false`, RTMS stays on the language given in `src_language` and does not auto-switch. A developer who wants every part of a transcript produced in one requested language therefore needs both controls: `src_language` to name the language, and `enable_lid: false` to hold RTMS to it.